When a user asks which repositories they have, something has to send the real request to GitHub. In an application using the Model Context Protocol (MCP), neither the application server nor the MCP client does this. The client issues a CallToolRequest, the message asking for a tool to be run, and the call to GitHub is made by the MCP server. That server then packages GitHub's repository data as a CallToolResult for the client.